Validating an MCP OAuth credential stored in a vault fails. Adding a Model Context Protocol (MCP) server through a session update fails too, and so does starting a new session for an agent that has MCP servers. In Claude Managed Agents (beta), all three failures result when an organization admin has used the Claude Console to turn off the MCP connector. Amazon Bedrock lacks that Console setting.